Removing a memory store directory by hand on a self-hosted Claude Managed Agents (beta) host is correct only when no worker is still running a session on that path, as happens after a worker was killed before teardown. Edits inside it that never synced cannot be kept. While a session is still active there, wait for its worker to clear the directory. The log line that prompts this decision, and names the directory, is `something already exists at the memory store's path`.